**Q: I turned thinking off on Claude Sonnet 5.5 the way its error message told me to, but my agent still receives thinking blocks. Did the setting fail?**

Thinking blocks are expected with that setting. Claude Sonnet 5.5 rejects `thinking: {"type": "disabled"}`, and the way to turn off up-front thinking on it is this value:

```json
{ "thinking": { "type": "between_tools" } }
```

With `between_tools`, Claude Sonnet 5.5 does not think before responding. It does write short updates between tool calls, and the Claude API returns those updates as thinking blocks, so an agent that uses tools can still see them.

One condition applies: send `between_tools` at `high` effort or below, set through `output_config.effort`.